**Breakdown says one number for "Members with usage" and Active users says another. Shouldn't those be the same? One of them must be wrong.**

Both can be right, because they measure different things in the Claude government organization admin portal. Three differences matter. First, **Members with usage** on the **Breakdown** tab (beta) includes members who only opened Claude Desktop, while **Active users** leaves them out and counts a person only if Claude answered them at least once. Second, the periods differ: **Active users** covers fixed daily, weekly, and monthly periods, and on **Breakdown** you choose the days. Third, **Active users** shows one kind of seat tier at a time, either **Anthropic-managed tiers** or **Self-managed tiers**. Note also that the **Members with usage** tile counts up to 10,000 members.